A QA engineer writing test conversations for a shopping assistant comes up with an awkward one: the customer wants an item sent back, but only on a condition involving a different order. He needs to decide what correct behavior looks like.

Anthropic's GitHub repository anthropics/single-agent-loop-kit handles this in its support desk example for the made-up company Tamberwick Home. The `returns` skill, the agent's instruction file for returns, gives the sample request "send it back if my other order is late". When a return depends on something else in this way, the skill tells the agent to settle that question first with the right tool, then act on the answer.

For his test, the order of steps is what matters. The agent first uses a tool to find out whether the other order is late, and the answer decides whether it opens the return with `start_return`.